**Node or Bun for `srt-proxy`: a comparison**

`srt-proxy`, the standalone HTTP proxy in Anthropic's Sandbox Runtime, runs on either Node or Bun. It asks a separate process, the decider, to approve the requests it forwards. The two runtimes differ in several respects.

| Topic | Node | Bun |
| --- | --- | --- |
| Minimum version | 22.12 | 1.4, or 1.4.4 with `--parent-proxy` |
| Build command | `bun run build:srt-proxy-node` | `bun run build:srt-proxy` |
| Build output | Single-file bundle | Single executable |
| Pipes with `--decider-in`/`--decider-out` | Fail at start | Accepted |
| `TRACK` request | `400` from the parser | `400` on 1.4; connection closed unanswered on 1.3 |

The compiled executable has autoloading turned off for `.env`, `bunfig.toml`, `tsconfig.json` and `package.json`.

Bun releases before 1.4 can neither take a handed listening socket nor terminate TLS in-process. Passing `--ca-fd`, the TLS-termination CA, on such a release stops start-up with exit code 2 and the message `srt proxy: tlsTerminate needs Node, or Bun 1.4 or later (this is Bun <version>)`. With no `--ca-fd` and a loopback `--listen`, the proxy handles plain HTTP only and turns away every CONNECT.

Node's pipe problem affects anonymous and named pipes alike. It shows up as `decider unavailable: write error: read ENOTCONN` with exit code 2, and a socket pair or the single `--decider-fd` descriptor avoids it. Bun and the compiled binary take pipes in both forms.

The proxy is written to refuse both `TRACE` and `TRACK` with `405` and deny code `method_refused`, without consulting the decider, since an echoed request would hand a decider-supplied credential to the client. The parsers of Node and Bun 1.4 treat `TRACK` as an unknown method before proxy code runs, and their `400` carries no deny code. In practice only `TRACE` sees the `405`.